**`planning_match` in the Claude Cookbook synthetic test data recipe**

`planning_match` is the Python regular expression match that captures Claude's planning text in the Claude Cookbook recipe "Generate synthetic test data for your prompt template" (published August 16, 2024). The recipe calls `claude-sonnet-5-5` through the Claude API's Python SDK and keeps the response text in `result`. Planning text is the plan Claude writes for a test case, placed between `<planning>` tags. The captured content is stripped of surrounding whitespace and wrapped in the tags again.

```python
planning_match = re.search(r"<planning>(.*?)</planning>", result, re.DOTALL)
if planning_match and not planning_text:
    planning_text = "<planning>\n" + planning_match.group(1).strip() + "\n</planning>"
```